**`availableModels` in the Claude Code CLI**

`availableModels` is the managed setting an admin uses to control which models users can pick in the Claude Code CLI. To cover the Default option as well, the admin adds `enforceAvailableModels`. On a cloud provider, these managed settings arrive by file or OS policy, or through a Claude apps gateway. The list sets only what users can choose in the app, so hard limits belong at the provider.